**Porting MCP conversion error handling to Go, Java or C#**

A team moving its Model Context Protocol (MCP) integration from Python to another Anthropic SDK has to adjust how it handles values that the Claude API doesn't support. In Go, the client-side MCP helpers return the failure as an error value, so the code checks for a returned `UnsupportedValueError`. Java and C# still throw, but what they throw is `AnthropicInvalidDataException`. The Python code being replaced catches the name that the remaining helper languages share: `UnsupportedMCPValueError`.